**Q: SSH and WSL sessions in the Claude Desktop Code tab: where do the deny rules for Desktop's own tools go?**

They go wherever the managed settings reach that session, and this depends on where it runs. With an SSH session, put the permission deny rules for Desktop's MCP servers (names such as `mcp__terminal`) into the managed settings that apply on the remote machine. With a WSL session, extend your managed settings to WSL so that the session picks the rules up. In both cases, use `permissions.deny`, because `allowedMcpServers` and `deniedMcpServers` can't block the tools that Claude Desktop adds to Code sessions.